**Q: A shell profile I can't edit exports an old `CLAUDE_CODE_USE_VERTEX`. How do I make Claude Code's settings file delete that variable?**

A settings file can set a variable but has no way to remove one. The workaround is to override it with an empty string in the `env` block:

```json
{
  "env": {
    "CLAUDE_CODE_USE_VERTEX": ""
  }
}
```

For provider selection, Claude Code treats the empty value as unset, so the stale export from the shell profile stops influencing that choice. The variable is not truly gone, however. Subprocesses still inherit it with the empty value, so a subprocess sees an empty variable rather than a missing one.